# How long a thinking block stays usable on Claude Fable 5.1 and Claude Mythos 5.1

A thinking block is the part of a Claude response that holds the model's reasoning. An application replays the block when it sends it back as part of the conversation history on a later turn. The launch of Claude Fable 5.1 and Claude Mythos 5.1 on September 1, 2026 tied replay to two conditions.

**The first condition is the receiving model.** Blocks from either model were preserved across turns only for the model that wrote them or for a newer one. When a block is replayed to an earlier model, the API drops it.

**The second condition is the prefix**, meaning everything ahead of the block: `system`, `tools`, and earlier messages. On Claude Fable 5.1, the API began checking that this prefix had not changed. For accounts that are new on or after August 31, 2026, replaying a block after such a change returns a 400 error. On Amazon Bedrock and on Claude Models on Google Cloud (Google managed), an account's newness goes by its first use of any Claude model on that platform.

Two betas from the same date help an application work within these conditions.

- The `thinking-binding-controls-2026-08-01` beta header makes drops visible, because the response lists dropped blocks in a field named `input_transformations`. It also lets the caller set `prefix_mismatch_behavior` to reject or to drop a block that fails the prefix check.
- Turn-scoped system messages (`mid-conversation-system-clear-at-2026-08-21` header) deliver a temporary instruction without an edit to `system`. A mid-conversation `role: "system"` message with `clear_at: "next_user_message"` renders for the current turn only and then stays in the history at no token cost. Such reminders don't accumulate, and they invalidate neither the prompt cache nor later thinking blocks.